**Q: What is the usual order of steps in a Zoom Virtual Agent integration, start to finish?**

The `build-zoom-virtual-agent` skill in the partner-built Zoom plugin for Claude (GitHub repository anthropics/knowledge-work-plugins) describes a common lifecycle pattern of six steps:

1. Configure a campaign or entry ID in Virtual Agent admin.
2. Initialize the SDK in a web or WebView container.
3. Wait for readiness before calling APIs.
4. Register bridge handlers when native orchestration is needed.
5. Handle the conversation lifecycle and UI state.
6. End the chat and clean up listeners.

Step 4 carries a condition, since it applies when native orchestration is needed. The sequence begins with admin configuration, before the SDK is initialized.